**Staging and production run under two separate accounts. If I copy a production Claude Haiku 5.5 transcript into staging to reproduce a bug, does the model's earlier reasoning come along?**

Only if the staging account is linked to the production account. Thinking blocks, the content blocks that carry the model's reasoning in a Messages API response, are tied to an account on Claude Haiku 5.5. They work in the account that produced them or in an account linked to it. When any other account sends one, the API drops the block before the model receives it. The request still succeeds, so staging returns a normal response that was generated without that reasoning. For a reproduction that includes it, replay the transcript through the production account or a linked one.